**A freight quoting bot that rebuilds its history**

A logistics startup's bot prices shipments with Claude. Some questions need one rate lookup, while others need a distance check, a carrier search and a fuel surcharge. The developer wants Claude to reason about these jobs, but the current code saves only visible text and function results when building the next request.

On Claude Platform, adaptive thinking, a form of Claude's thinking feature, can be combined with one tool call or with several. A tool call is Claude's request to run a function, so both simple and multi-step quotes fit. The history code needs attention, though. When thinking is used with tools, the thinking blocks, the parts of a response that carry Claude's reasoning, need to be passed back correctly.

Anthropic's cookbook "Use thinking with tools" shows the combination and how to return the blocks: https://platform.claude.com/cookbook/extended-thinking-extended-thinking-with-tool-use.